The Amazon Location Service plugin, which the Claude plugin marketplace lists for adding geospatial features to applications, connects to the AWS MCP server. The purpose of that connection is live API access. The plugin therefore has two parts working together: the link to the AWS MCP server and the written guides and reference documentation that come bundled with it.